**One message, two answers at cancellation**

Cancelling async work on the Claude API can require the application to write more than one `tool_result` into the same `user` message. One is the `failed` result for the stopped call. The others answer whatever tool calls Claude's last response left without a result. If Claude called `wait` and the application was still holding that call, the recommended text for it is `A result arrived.` When the open call in that response belongs to a server tool or the MCP connector, the application follows the rules for requests with server tools.